Aisha, a site reliability engineer, keeps a checklist of Claude options for her company and updates it by asking administrators in chat. Two rows are stale: whether monitoring data from Office agents has a destination, and whether talking to Claude by voice is switched on.

She can fill both rows from the Claude Compliance API using `GET /v1/compliance/organizations/{organization_id}/settings`. The boolean `office_agents_otlp_export_configured` reports whether an OpenTelemetry endpoint is set for Office agents monitoring. Being a boolean, it says only whether an endpoint is set. Cowork monitoring has its own entry, `cowork_otlp_export_configured`. The boolean `voice_mode_enabled` reports whether the organization's setting for voice mode is on.

The request needs the organization's UUID in the path. Unknown organizations and those outside the API key's organization hierarchy return 404.